A payments team lead notices that her incident threads keep asking the same three things: where a slow job's time went, how big the hit was, and what traffic was crossing a boundary. She wants to know whether Claude has standard pictures for them.

It does. Anthropic's claude-tag-oncall plugin, in the GitHub repository anthropics/claude-tag-plugins, has a charts reference, `references/charts.md`, that fixes three shapes. The time chart shows where the wall-clock of one thing with an id went, with a stalled / slowed-down / just-long verdict. The volume graph shows one metric over time as a rate, with the incident window and threshold marked. The ingress/egress graph shows traffic in versus out per boundary, with a source→destination breakdown of the change.

The reference defines chart shapes only. The data comes from whatever the session can read.